To follow conversation about coordinating the official Model Context Protocol (MCP) SDKs, there are two written venues. One is on Discord, in the channel `#general-sdk-dev`. The other is GitHub Discussions for modelcontextprotocol/modelcontextprotocol, under the SDK Working Group category. Tier reviews, release coordination, and cross-SDK design are also taken up in a 45-minute session held biweekly. The channels and the session both belong to the MCP SDK Working Group.